The `command`, `args` and `env` fields of a plugin's stdio MCP server entry, in the plugin's `.mcp.json` or `plugin.json`, give plugin developers a way past Claude Code's cached connection failure. Claude Code normally skips such a server when a connection failed less than 15 minutes earlier. Changing any one of those three fields makes it try the connection in the next session or `claude -p` run that loads the changed entry.